Travelers at a railway station's help kiosks walk off if answers lag, so the operator pays extra for quicker output from Claude Opus 5.5. One shared config applies that setting to the kiosks' Messages API calls and to a Claude Managed Agents agent.

The setting is fast mode, `speed: "fast"`. On Claude Fable 5.2, Messages API requests keep it only on a platform or hosting option where fast mode is listed as available for the model, such as the Claude API. Everywhere else, and in Claude Managed Agents, it must be removed. Claude in Microsoft Foundry uses a `claude-fable-5-2-fast` deployment with no `speed`.

Costs need a new baseline: on the Claude API, fast mode is $16 per million input tokens and $80 per million output tokens. The `fast-mode-2026-02-01` beta header isn't needed, although Claude API requests that send it keep working.